On Google-managed Claude in Google Cloud, a nutrition-app company already runs its internal analytics assistant with extra safeguards. A second team is now preparing a product for clinics and wants to switch on the HIPAA option for it this week.

The two plans interact. The safeguards are Enterprise Frontier Safeguards (EFS), which is in beta, and the option is HIPAA readiness, which needs a Business Associate Agreement (BAA) with Anthropic. With such a BAA, EFS is not currently available on Claude Models on Google Cloud (Google managed). The same holds for Amazon Bedrock.

Because the company already uses EFS on one of those two platforms, it should ask its Anthropic account team before it turns on HIPAA readiness. The conversation comes first, ahead of any change to the setting, and should cover the analytics assistant's existing use of EFS.